A support operations lead is about to turn down automatic retries and ought to see what that choice causes, while people who accept retries need no such warning. The html-plan plugin does this with `data-if="name=value"`. Placed on any element, it shows that element only under that answer, where `name` is a control in a `doc-ask` decision form. It also accepts `!=`, `~` for contains, and `&&`. The skill says to use it for consequences.

```html
<doc-ask id="retry">
  <p>Should a failed send retry on its own?</p>
  <label><input type="radio" name="retry" value="3" checked> Yes, 3 times, 5 minutes apart</label>
  <label><input type="radio" name="retry" value="no"> No</label>
</doc-ask>
<div data-if="retry=no"><doc-note tone="warn">Then claim 4 fires on the first failure.</doc-note></div>
```

The warning note appears only when the reader selects "No".